A relay for API traffic is up and running at a perfume-formulation startup, and the agent's containers are configured to use it. Direct connections to `api.anthropic.com` still succeed, though, so the work is half done.

In a self-hosted Claude Managed Agents (beta) sandbox, code can call the Claude API with its own Developer API key and use features that contact other servers, such as the MCP connector. Stopping data from leaving this way takes two measures together:

1. Put a proxy outside each sandbox that forwards only that session's calls to the API.
2. Block every other route to the API.

The startup lacks the second, and should confirm that its relay meets the first. The NVIDIA OpenShell sandbox example, at `managed-agents/self-hosted-sandboxes/openshell` in the `anthropics/claude-quickstarts` repository, shows the arrangement with a spawn script, your own launcher for each session's sandbox.